Zocks lists three meeting tools for Claude on its page in the Claude marketplace, each with the prefix `meetings`:

```
meetings_list_past_sessions
meetings_list_upcoming_sessions
meetings_get_transcript
```

Two of the names use the verb `list`, one for past sessions and one for upcoming sessions, while the third uses `get` for a transcript. Meeting insights are among the financial advisor client data that Zocks says it connects to Claude.